Enterprise Frontier Safeguards (EFS) affects data retention from the point of getting access. On Claude Platform, where EFS is in beta, workspaces that are configured to retain data may then keep copies of your API requests and responses. This holds whether the workspace retains data in Anthropic-managed storage or in your own bucket. Copies that have been kept remain after later changes to workspace or organization settings.